While adding an "Approve deploy" button to a DevOps chat bot, a developer has to tell the server which pending action was approved. He goes looking for an identifier starting with `toolu_`, because the field he must fill in is called `tool_use_id`.

In Claude Managed Agents that is the wrong identifier. The `user.tool_confirmation` event, which allows or denies a waiting tool call, takes the ID of the tool-use event itself. That is `event.id`, typically of the form `sevt_...`, and not a `toolu_...` ID.

The bot should store `event.id` when an `agent.tool_use`, `agent.mcp_tool_use` or `agent.custom_tool_use` event arrives with `evaluated_permission === 'ask'`, and send it back on click. In the TypeScript SDK:

```ts
await client.beta.sessions.events.send(session.id, {
  events: [{
    type: 'user.tool_confirmation',
    tool_use_id: event.id, // typically sevt_...
    result: 'allow',
  }],
})
```